**Runs for** and **Excluded users** are settings of Claude Code's PR Steward that can block it on a github.com pull request from a bot already listed in the `steward:` block of `.claude/skills/steward/SKILL.md`. PR Steward doesn't start if **Runs for** is **Listed users only** and the bot's login isn't among the listed users, or if **Excluded users** includes the login. Ask an Owner to add the login to the listed users or remove it from **Excluded users**, then comment `@claude steward`.